Leave the loop when the session has ended, or when it has gone idle without needing anything from you; stay in it otherwise. That is the exit rule for streaming a Claude Managed Agents session with the beta PHP SDK. An ended session shows up as `session.status_terminated`. Idleness shows up as `session.status_idle`, and the stop reason that means "the client still owes an answer" is `requires_action`.

```php
$done = $event->type === 'session.status_terminated'
    || ($event->type === 'session.status_idle'
        && $event->stopReason->type !== 'requires_action');
if ($done) {
    break;
}
```